**Surely a search only returns snippets, so a network allowlist in Claude Managed Agents can't affect it? I was going to leave the host list blank and let the agent search freely.**

That plan gives the agent nothing to read. With `limited` networking, the environment's `allowed_hosts` list filters `web_search` as well as `web_fetch`. Search results from hosts that the list does not match are left out. When the list contains no hosts at all, no `web_search` call returns a search result and no `web_fetch` call returns a page.

List the sites that the job needs in `allowed_hosts`, and repeat them in the tool's `allowed_domains`. Each host added to `allowed_hosts` becomes reachable from the sandbox too. This filtering belongs to `limited` networking alone: `unrestricted` networking and self-hosted environments do not limit these tools.